While filling in the identity provider's settings for a restaurant-menu translator, an infrastructure engineer reaches the audience field and doesn't know what to enter. The back end has to prove who it is both when calling Claude and when connecting a restaurant's account.

A Linked billing back end (Claude Platform OAuth, beta) presents a JWT, a signed token from your identity provider, in two places, each with its own audience rule.

The first is federation, which authenticates your operator service account to the Claude API. That JWT must carry your federation rule's audience, and a rule with a blank audience expects `https://api.anthropic.com`.

The second is `auth.claude.com`, where the JWT serves as the client assertion, for instance in the code exchange. It must have exactly one audience: the app's **Expected audience**, found on its **Client authentication** tab.